An access token from the gcloud command line fills the `Authorization` header when a Managed Agents session's resources are requested through `claude.googleapis.com`. The shell runs the gcloud command inline and places its output after `Bearer`. Two more headers set the version and the beta value:

```bash
-H "Authorization: Bearer $(gcloud auth application-default print-access-token)"
-H 'anthropic-version: 2026-10-21'
-H 'anthropic-beta: managed-agents-2026-04-01'
```

These headers make up the curl example for the beta List Session Resources endpoint on Google Cloud (Anthropic managed).